Boris Cherny appears as a featured speaker on the claude.com page for the on-demand webinar "Claude Code for Financial Services." The page gives his role as "Head of Claude Code @ Anthropic" and calls him "the inventor of Claude Code" when inviting financial services engineering teams to join him for the hands-on session.